Once a developer has finished testing the Claude Agent SDK (Python) research agent on Docker, the running container and its network still need cleaning up. The Claude Cookbook recipe "Hosting your agent", published May 22, 2026, handles this for its tier 1 deployment with a single line:

```bash
cd hosting/docker && docker compose down
```

In the recipe's sample run, the output showed `docker-research-agent-1` stopping and being removed, followed by the removal of the `docker_default` network. The command responsible is Docker Compose's `down`.